Claude Sonnet 5 has adaptive thinking on by default. Adaptive thinking is the name of the thinking mode that is active on this model without a developer turning it on. Anthropic flagged this default in its changelog as one of the points for anyone migrating from Claude Sonnet 4.6, next to the removal of manual extended thinking with `budget_tokens`.